**Cleaning up turns that I keep after a summary**

*When I re-add recent turns after the `compaction` block, can I copy them over as is? Some include tool calls and thinking.*

Mostly. With the Claude API's threshold compaction (beta, header `compact-2026-01-12`), turns reinserted after the summary block keep their text and tool blocks untouched. The assistant turn loses its `thinking` and `redacted_thinking` blocks, and if that empties it, the turn is dropped. This Python version keeps the last three messages:

```python
preserved_messages = [
    {
        **message,
        "content": [
            block
            for block in message["content"]
            if block.type not in ("thinking", "redacted_thinking")
        ],
    }
    if message["role"] == "assistant"
    else message
    for message in messages[-3:]
]
preserved_messages = [
    message for message in preserved_messages if message["content"]
]
```

The second step discards any message left without content. Thinking is stripped because, on models with preserved thinking, it fails the prefix check once a summary replaces the history.